**How do I find out who shared or deleted an artifact?**

*Enterprise plan. A page someone published from Claude Code disappeared, and I want to see who did what.*

Query the Activity Feed in the Compliance API, which Enterprise plans can use for this. It shows who published, shared, or deleted an artifact, the live web page that Claude Code publishes to claude.ai. To narrow the feed, filter by activity type. You find the relevant types by expanding `activity_types` in the Activity Feed reference and looking for the names that contain `artifact`. For your missing page, filter on those types and look for the deletion.